**Which error codes can List Project Tag Values return?**

*For error handling: what specific failures should I branch on when listing project tag values via the Claude Admin API, and where is the code in the body?*

Read `error.details.error_code` in the response body. For `GET /v1/organizations/apps/project_tag_keys/{project_tag_key_id}/values`, three codes are defined:

- `cmek_key_disabled`, HTTP 400
- `tag_key_not_list`, HTTP 400
- `sandbox_egress_restricted`, HTTP 403

Two of them share status 400, so the status alone won't tell them apart. `tag_key_not_list` appears when the tag key's `allow_any_value` is `true`. The general HTTP errors that any method can return apply here too, so keep a fallback branch. The endpoint is part of the project tags Admin API, in beta for eligible Claude Enterprise organizations.